A retired music teacher, Odile, spends an evening talking with her AI assistant about arts education and decides she wants to give money to a charity working in that area. She would like to do it right there, without opening a browser tab and hunting for a donation form.

The Claude marketplace lists a plugin built for this, Fundraise Up for Donors, whose tagline reads "Give to a nonprofit without leaving the conversation." It gives an AI assistant access to nonprofits on the Fundraise Up platform, so the organizations it reaches are those on that platform. Odile adds it through the "Add to Claude" button on the listing, and from then on her assistant can work with those nonprofits inside the chat.